To remove a Managed Agents session for good through the Claude API, send an HTTP DELETE request to the session's own path, which is `/v1/sessions/` followed by the session ID. The removal is permanent, and the API answers with a `BetaManagedAgentsDeletedSession` object that confirms it. This operation is in beta and is named Delete Session. Its full route is written as `DELETE /v1/sessions/{session_id}`.